A Console Admin API key (`sk-ant-admin01-...`) cannot call the Claude Enterprise Analytics API. That API and the Claude Code Analytics API are both listed under the Admin API reference, yet they are separate APIs. An organization using both the Claude Platform and Claude Enterprise can provision a Console Admin API key and an Analytics API key, then use each API for its own data.